Custom Universe, a real-time 3D scene engine aimed at robotics labs, was built by Jake Stevens and Mauricio Pereira, who met at the Claude Opus 4.8 Build Day hackathon in June 2026. Stevens is a Rochester Institute of Technology computer-vision graduate who runs Luminal, a startup focused on speeding up AI models. Pereira is an MIT robotics graduate who runs Coat Robotics. He brought a problem he knew firsthand: robotics still lacks training data, and synthetic environments are hard to build.